"Can we split the history into before and after?" asks the finance partner of a developer who loads Claude usage into a hotel group's data warehouse. The developer plans to tag every chat dated after the announcement as newly counted, then re-pull older months so that they match.

Neither step works with the Claude Enterprise Analytics API. Its November 20, 2026 change to when a chat in Chat and Cowork unified counts as a session was set to reach chats gradually. Existing chats could change later than new ones, and each chat followed the previous rule until the change reached it. Activity from before then was not recounted, so re-pulling it does not apply the new rule. The API also did not show which rule a chat follows. The developer can label the period from November 20 as mixed, without assigning a rule to individual chats.